An item lacking a complete trace contributes to no claim and no count: it is labeled unproven and set apart, with a note on what stopped the trace. A suggestive file name, a statement in the docs or the intent behind a configuration setting cannot stand in for the real code path, followed from the entry point and written down. Anthropic's Claude Security plugin imposes this standard of proof in the third step of its Early Reachability Audit.